Onboarding finished an hour ago for a restaurant group that uses a menu-planning tool, and the tool's developer wants the smallest possible smoke test. It should send one message to Claude on Amazon Bedrock as this customer, whose retained prompts and responses go to customer-controlled storage.

That arrangement is Enterprise Frontier Safeguards (EFS), and an EFS request names two things: the end customer's Bedrock project (`proj_...`) and the user profile linked to it (`uprof_...`), which identifies the customer to Anthropic. In the Anthropic Python SDK, at its latest version with the Bedrock package, `AnthropicBedrock` takes the project's Region, `user_profile_id` carries the profile, and `extra_headers` carries the project:

```python
from anthropic import AnthropicBedrock

client = AnthropicBedrock(aws_region="us-east-1")

message = client.messages.create(
    model="us.anthropic.claude-fable-5-2",
    max_tokens=128,
    messages=[{"role": "user", "content": "Hello"}],
    user_profile_id="uprof_011CZkZCu8hGbp5mYRQgUmz9",
    extra_headers={"X-Amzn-Bedrock-ProjectIdentifier": "proj_abc123def456"},
)

print(message.content)
```

A missing or mismatched profile returns a 400 error.